**Proxying clients that were never configured for it**

Regular proxies depend on the client, which has to connect on purpose and use HTTP CONNECT or SOCKS. That is a problem in a Claude Code or Agent SDK deployment where some of the agent's tools disregard `HTTP_PROXY`/`HTTPS_PROXY` and open direct connections. What helps is a proxy that picks traffic up at the network level and accepts raw TCP connections redirected to it, with nothing set on the client side. Such a proxy is called a transparent proxy, and Squid or mitmproxy can act as one when run in transparent mode.